VS Code users who want to see what their Claude Code usage is attributed to can view cache misses, long context, subagents and per-skill/agent/plugin/MCP breakdowns over a 24h or 7d window. This usage attribution arrived in Claude Code 2.1.174 in the Account & usage dialog (`/usage`). For people who want mouse-wheel scrolling in fullscreen mode without acceleration, the same version supplied a setting to disable it, named `wheelScrollAccelerationEnabled`.